**An upstream service hands me pictures as base64 strings, and others arrive as links. Does the Rust SDK cope with both?**

Yes. The Anthropic Rust SDK (beta) creates images and documents from four sources: bytes, a URL, base64 data, or an uploaded file. Your two cases look like this, with an uploaded document added for comparison:

```rust
let question = MessageParam::user([
    ImageBlockParam::from_base64("iVBORw0KGgo=", Base64ImageSourceMediaType::Png).into(),
    ImageBlockParam::from_url("https://example.com/photo.jpg").into(),
    DocumentBlockParam::from_file_id("file_abc123").into(),
    ContentBlockParam::text("What do these show?"),
]);
```

`from_base64` takes the encoded string plus a media type, here `Base64ImageSourceMediaType::Png`. `from_url` takes just the address, and `from_file_id` takes the ID of a file you uploaded earlier. For raw bytes there is `ImageBlockParam::from_bytes`.